A film production company tracks how its freelance editors sign in. The developer's chart shows email link logins for freelancers on outside domains through mid-November 2026, and then the line stops, although the editors keep working.

This reflects a change in what the Compliance API Activity Feed records. Account-level activities, which belong to a member's account and include `magic_link_login_succeeded` and `user_logged_out`, are recorded only for members on domains the parent organization has verified. Until about 17:00 UTC on November 13, 2026, the feed could also record them for members on other domains.

The older entries were not removed, and a parent organization key still returns them from `GET /v1/compliance/activities`. To resume recording for the freelancers, the company must verify their domains. The period before verification is not backfilled.